**Agent SDK and `claude -p` requirements for auto mode**

The Agent SDK has a separate minimum version for each language if scripts and CI (continuous integration) jobs are to keep using auto mode after February 16, 2027: 0.3.345 or later for TypeScript, and 0.2.192 or later for Python. Claude Code must also be updated anywhere this command is run:

```
claude -p
```

Anthropic listed these steps in its December 18, 2026 notice that auto mode will require server-side safety checks from February 16, 2027.